Three setups for a real-time trivia host, built on the Claude API, finish so close together that the studio's engineers each champion a different one. The producer had also set a target response time and wants a plain yes or no.

A measured latency search, which weighs many speed changes on an eval, handles both matters in advance. Five decision rules are written down once the baseline, the current setup, has been run, and one of them (rule 5) settles ties. The search ends with two results: the fastest eligible configuration at no more than today's cost per task, and the fastest within the cost limit. Each result is listed with its tied set, so the near-equal setups stay visible. Because the producer gave a target, the report also says for each result whether it meets that target.